**Who is calling my server, and which agent is calling out?**

Identity questions point in two directions on a self-hosted Claude Managed Agents server. For incoming requests, you may want OpenID Connect tokens from your identity provider accepted and roles derived from groups, without retiring the server API key: that's single sign-on. For outgoing MCP calls, a receiver may want proof of the agent behind them in the form of a signed, short-lived token: that's agent tokens. Both are optional, and neither exists on the hosted service.